A diagnosis from the Claude on-call agent in Anthropic's oncall-kit always has the same shape. It opens with what's happening, then gives the root cause with a confidence level, the blast radius, the proposed fix and what was ruled out. The last part is a line labeled "would change my mind." The kit's `ONBOARD.md` guide presents this order to engineers who join the channel.